A coding assistant built on Claude is meant to fix bugs in a mobile game's codebase. Its team scores each run by whether the assistant ran the test suite before answering, reasoning that careful assistants write better fixes. The score has risen for weeks, and nobody knows whether more bugs are being fixed.

Running the tests is a behavior the team assumes goes along with good fixes. The fix itself is the outcome. Before starting `/claude-api hillclimb`, the flow that repeatedly changes an app and reruns a fixed eval (a scored set of prompts), the team should make sure the eval measures the outcome it wants to improve, and not only a behavior assumed to correlate with it.

Here that means grading each case on whether the bug was resolved, so that the number the loop moves reflects what the team cares about.